**Our offboarding bot has a federated token with `org:admin`. When an admin leaves the company, can it remove them from our Claude organization?**

It can't. A token minted through Workload Identity Federation (WIF) acts as a service account, and such a token is not allowed to invite admins, change admins or remove admins of your organization. Holding the `org:admin` scope doesn't lift that limit.

The two ways of getting an `org:admin` token carry different permissions: one from your own login acts as a user, while a federated one cannot perform every operation. A related restriction applies to service accounts, where a federated token cannot set `organization_role` to `admin`. Keep admin changes out of the bot's job.